The `inference_hooks_circuit_breaker_tripped` activity stands as the Activity Feed's record of the whole window in which a Claude Enterprise organization's Inference hooks circuit breaker is tripped. During that time the AI security server isn't contacted and no per-request Inference hooks activities are written. The trip activity needs the Compliance API enabled. If the breaker later resets through automatic recovery, that reset isn't recorded, whichever mode is selected.